An HR team that wants Claude to draft an onboarding plan without contacting anyone can write that restriction into a skill, the saved instructions Claude follows for a task. The output is then a doc, a format that suits a hiring manager who will work from the plan, while sending invitations and messages is ruled out. Claude Academy's HR tutorial shows this pairing of a doc output and a no-sending rule in its sample skill, which is invoked as `/first-week-plan`.